The `customer-inquiry-intake` skill in the Claude for Manufacturing plugin names whatever its bid/no-bid recommendation on an RFQ (request for quote) could not check, for example manufacturability when no capability profile was available. The skill gives its reason: a recommendation that leaves this out reads exactly like one that checked everything. It identifies that as the failure the plugin's shared file `absent-is-not-zero.md` exists to prevent.